**Memo to a product lead: why our ranking eval has no publishable score yet**

You asked whether the latest number from our Claude-powered result-ordering feature can go in the launch deck. It cannot, and the cause is the metric.

We improve the app by hill-climbing: run a fixed eval, read the failures, change the code, run again. Usually an analyzer (the part of the loop that reads transcripts and proposes changes) is kept away from a held-out group of cases, and that group supplies the reported score. Our metric is pairwise ordering, which compares cases with each other. Cross-case metrics of this kind, ranking included, fragment when computed inside a slice, so we did not split the data. A small eval set calls for the same decision.

Each round works like this:

- The entire set is scored.
- The analyzer gets a few failure transcripts picked for that round, with no permanent slice assigned to it.
- Every prompt runs several times. These repetitions, called reps, matter because model output differs from run to run, and repeating a prompt narrows the estimate. With more than one rep, results are recorded as "k of N reps passed" in place of a lone pass or fail.

The report marks each round's score as *directional*. A gain that persists across reps is real signal, and we steer by it. Since nothing was held out from the analyzer, the headline is a number for iterating and should not be published.

Reps have one limit. They shrink only the noise that they sample afresh. If a runner generates an artifact once and reuses it in every rep, the variance of that build stays exactly as large as before.